**Finishing server tool calls that have no result**

Server tools are run by the Claude API, and a turn can pause while some of their calls still lack results. With the Resumable Messages beta enabled, sending the response's token back makes the API execute those outstanding calls, leaving out skipped calls:

```json
"resumption": {"type": "enabled", "token": "Er0BCkYIBxgC..."}
```

This kind of stop is a `pause_turn` response, which carries `stop_details.resumption` and contains no incomplete block. Track `container` objects as well: if one appeared in a response of the turn, include the most recent container ID each time you resume.